Leila, a QA tester, turned on quicker replies in a Slack thread that had been using Sonnet, and Claude's answer named an Opus model she never requested.

That switch is part of how fast mode works in Claude Tag. Fast mode, enabled with `@Claude !fast`, runs on Opus models. A thread that's already on Opus keeps its model. A thread on anything else, Sonnet included, is moved to the newest Opus model the person can use, and Claude's reply states which one. The move doesn't guarantee more speed: replies get faster only when that particular Opus version supports fast mode. If Leila sees no improvement, the version named in the reply may not support it.